Mei moved from the platform group to a research lab inside the same company and kept her workstation. Claude Code still insists on the old group's central sign-in, which she thinks no longer applies to her, and she has been hunting through her own preferences for a switch.

The requirement comes from managed settings, which an administrator applies to the machine. When they set `forceLoginMethod` to `"gateway"` or set `forceLoginGatewayUrl`, Claude Code needs the Claude apps gateway sign-in, shown in the product as the Cloud gateway.

If Mei believes her machine shouldn't require the gateway, the route is to contact the administrator who manages it and ask them to remove `forceLoginMethod` and `forceLoginGatewayUrl` from its managed settings. Her request should name both keys, since either one can trigger the requirement.